**Claude 3 Sonnet for high-throughput tasks (2024)**

Claude 3 Sonnet offered the best balance of intelligence and speed for high-throughput tasks, according to a reference answer in the evaluation set of the Claude Cookbook's Retrieval Augmented Generation guide. Sales forecasting and targeted marketing were the tasks given as examples. The guide was published July 2, 2024, and the statement was made for the Claude 3 models.